**Change request walkthrough: moving the token endpoint to a private address**

An OAuth authorization server accepts workload authorization grants, the signed JWTs that a self-hosted Claude Managed Agents deployment trades for MCP server access tokens. Its issuer URL is `https://auth.example.com`. A network engineer proposes this change:

> New token endpoint: `https://tokens.internal.example.com/token?pool=agents`, on a private address. The old metadata address will redirect to the new host.

Three details block approval:

1. A token endpoint on a private address must share the issuer URL's host, and `tokens.internal.example.com` differs from `auth.example.com`.
2. The `token_endpoint` must be `https` with no query, so `?pool=agents` has to go.
3. The RFC 8414 or OpenID Connect metadata must be served with no redirect.

The revised request uses `https://auth.example.com/token` and serves the metadata directly, still with the exact `issuer` and the JWT bearer grant type in `grant_types_supported`.

Since the issuer URL stays the same, the MCP server's RFC 9728 metadata remains correct:

```json
{
  "resource": "https://mcp.example.com/orders",
  "authorization_servers": ["https://auth.example.com"]
}
```

Here `resource` is the URL that agents call, and the issuer URL must match exactly. This document is also served without a redirect, at the well-known address and at any `resource_metadata` address in the MCP server's `401`.

The deployment's operator needs the token endpoint from the administrator, together with the exact issuer URL, scope names, and any client ID. The administrator's note must also state whether any service on those ports or the MCP server's ports, an admin API for instance, trusts the deployment's network.